**Q: I'm new to the Claude API. Right now every tool call goes back through the model before the next one happens. Is there a way for Claude to just run my tools from a script?**

Yes, the feature is called programmatic tool calling. Claude writes code that calls your tools, and that code runs inside a code execution container, which is the sandboxed environment provided by the code execution tool. The script makes the calls itself, so the model doesn't need a round trip for each one. Your application still supplies each tool's result when the running code asks for it. To use the feature, include the code execution tool at version `code_execution_20260120` or later and pick a model that supports it, such as `claude-opus-5-6`.